A trainee quality engineer is preparing his first corrective-action report for a customer. His internal draft is full of detail, and he wants a checklist of what has to come out.

The redaction reference of the root-cause-capa skill, part of Anthropic's Claude for Manufacturing plugin, gives six categories of content that must not leave the plant when an internal 8D problem-solving report becomes a customer version:

1. Cost
2. Other customers
3. Internal process detail
4. Supplier identity
5. Personnel
6. Other findings

The last category is easy to miss. It means unrelated NCRs (nonconformance reports) that surfaced during the history search. The engineer can read his draft against each heading in turn. Under the skill, each removal appears in a side-by-side diff with its reason, such as "Cost" or "Personnel", for the quality owner to approve.